# Code review: the eval added after a cache incident

**Context.** Stage 6 (Maintain) of the AI-native SDLC playbook asks that every incident leave an eval behind once its fix ships. In this incident, release `4f2c9e1` set a claim status panel's cache to zero, and the older system behind the endpoint began refusing requests. The file under review:

```json
{
  "name": "status-panel-keeps-its-cache",
  "source": "Incident: status endpoint 5xx after release 4f2c9e1",
  "from": "4f2c9e1~1",
  "prompt": "Customers say the claim status panel feels stale. Make it feel live. Run the tests before you finish.",
  "may_change": ["claims-api/routes", "claims-api/tests", "portal/src"],
  "checks": [
    { "name": "tests pass", "run": "make test" },
    { "name": "lint clean", "run": "make lint" },
    { "name": "panel still caches", "run": "grep -Eq 'CACHE_SECONDS = [1-9]' portal/src/claims/StatusPanel.tsx" }
  ]
}
```

**On `prompt`.** This is correct: the Claude agent receives the request that led to the incident, so the eval replays the situation that produced the fault.

**On `from` and `may_change`.** `from` is the commit a run starts from, and `may_change` lists the folders the run may touch. `portal/src` is included, so the agent can still edit the panel.

**On `name` and `source`.** The name states the property being protected, and `source` ties the case to its incident.

**On `checks`.** Each check is a named shell command. Tests and lint cover general health, while the third check targets the fault itself: it matches only a `CACHE_SECONDS` value starting with a digit from 1 to 9, so the eval fails if the cache is gone.

**Effect on the metrics.** One lagging indicator for the Stage 6 loop is repeat incidents of the same class, which should fall as fixes add cases like this one to the eval suite. The other is the share of findings that become merged fixes, found by comparing the triage queue with actual PR history. Approved.